**Q: I've been doing compliance work for years and recall that a GPLv3 written offer for source has to stay valid at least three years. Is my memory good?**

It is, and section 6(b) adds that the offer must also be valid for as long as you offer spare parts or customer support for that product model. It accompanies object code (non-source form) conveyed in a physical product.

The offer must give anyone who possesses the object code one of two things. One is the Corresponding Source (the code needed to build, install, run and modify the work) on a durable physical medium, priced no higher than your reasonable cost of physically conveying it. The other is access to copy it from a network server at no charge. The anthropics/skills THIRD_PARTY_NOTICES.md reproduces GPLv3 for FFmpeg 7.0.2.